**Q: I'm an engineer at a small company and curious how Campfire got Claude into its accounting product quickly. Did they use anything ready-made from Anthropic?**

A: They did. Campfire's engineering team, led by CTO Paul Nichols, used what Anthropic's case study calls Claude's financial "recipes" API framework for rapid deployment. John Glasgow, CEO and Founder of Campfire, described it this way: "Our engineering team found a lot of value in Anthropic's 'cookbook' to build AI into our product." According to the case study, the framework let Campfire optimize its roadmap so that it could save the largest number of customers the most amount of time.